# Code review: adding compaction to a Ruby tool runner

The pull request adds compaction (summarizing earlier messages) to an agent built on the Anthropic Ruby SDK's beta tool runner, under the `compact-2026-09-04` beta.

**Comment 1: remove `compaction:` from the runner's arguments.** A tool runner can't take that param, since each request in the loop would compact once more. Call `#compact_before_next_turn`. The config moves over unchanged, because the method accepts what the `compaction:` param of `messages.create` accepts.

**Comment 2: drop the `compact_*` edit from `context_management`.** With that edit present, `#compact_before_next_turn` raises an `ArgumentError`. The error also fires if the edit is added while a compaction is pending.

**Comment 3: delete the code that strips params by hand.** The API doesn't accept some params together with `compaction`, and the runner already omits them from the compaction request and sends them again afterwards:

- `context_management`
- `stop_sequences`
- a `tool_choice` that forces a tool (`any` or `tool`)
- the output format: `output_config[:format]`, also in each entry of `fallbacks`, or the deprecated `output_format`

**Comment 4: the "skip if this is the summary" check is redundant.** A call made while handling the compaction response does nothing, so the threshold can't compact twice. Repeated calls before the compaction runs don't stack either, as each one replaces the pending compaction.

Suggested version, where `search_docs` is the project's tool:

```ruby
runner = client.beta.messages.tool_runner(
  model: "claude-sonnet-5-6",
  max_tokens: 1024,
  betas: ["compact-2026-09-04"],
  messages: [{role: "user", content: "Find every page that mentions rate limits."}],
  tools: [search_docs]
)

runner.each_message do |message|
  if message.usage.input_tokens > 100_000
    runner.compact_before_next_turn({type: :summarize, instructions: "Keep the page URLs found so far."})
  end
end
```